# Worked example: two carts, one election in a Claude MCP App

A connector exposes a `show_cart` tool that renders a shopping-cart widget as an MCP App. Claude calls it twice in one conversation, so two widget iframes are mounted, A and then B. With the supersession pattern in place, the sequence runs as follows.

**First call.** The server stamps the tool result with an election key, a `{createdAt, seq}` pair placed in `structuredContent`, which is the typed JSON payload slot of an MCP tool result. `createdAt` is the server's wall-clock time and `seq` is a monotonic counter, 1 for this call.

**Widget A starts.** Soon after `connect()` resolves, the host hands A the tool result that mounted it, using the `toolresult` event of the `@modelcontextprotocol/ext-apps` SDK. A opens a `BroadcastChannel`. The event carries the key, so A broadcasts it; the broadcast depends on the key being present in that event.

**Second call.** The new result has a later `createdAt` and `seq` 2. Widget B receives it through its own `toolresult` event and announces the key on the channel.

**The message reaches A.** Claude serves both iframes from the same sandbox origin on `*.claudemcpcontent.com`, as it does for all widgets from a single connector, and the sandbox includes `allow-same-origin`. B's broadcast therefore reaches each instance from that connector in the current conversation. A fixed `ui.domain` can widen this scope.

**A steps down.** Having seen a younger sibling, A marks itself superseded. Its UI turns grey, its buttons are disabled, and any call that would mutate model context or inject a message is short-circuited. B remains the interactive cart.